The 4D Framework of AI Fluency is made up of four interconnected competencies: Delegation, Description, Discernment and Diligence. Claude Academy teaches it in the course "AI Fluency for pK–12 educators," which presents the four as the grounding for every productive AI collaboration an educator has. By the end, learners should be able to define AI Fluency and explain how the framework applies to their teaching practice.